How safe is a minor version bump of the Rust client for the Claude API? It carries no promise of a stable interface. Code that compiles against `anthropic` 0.1 might need edits when the project moves to 0.2, because a release of that size is allowed to alter the SDK's interface. The reason is that Anthropic's Rust SDK is still in beta.